Even thorough logging leaves gaps when diagnosing a slow Claude API application. Timestamps and `usage` objects supply numbers, but the structure that produced those numbers is recorded elsewhere. To complete the profile, a developer opens two parts of the project: the code that builds each request, and the agent loop that drives a task through repeated model calls. These are the sole source of the application's structural facts, and examining them costs nothing in API fees.